Claude Code's sandbox limits where shell commands can write and which sites they can reach. Anthropic reports that in its internal use the sandbox cut permission prompts by 84%. Anthropic's engineers also code on remote virtual machines (VMs), where agents can reach only an approved list of destinations. Both appear in "The path to an AI-native SDLC" (December 17, 2026), which advises setting limits on what agents can reach before giving them more autonomy.